**Q: I only care about join, leave and chat events in the Zoom Video SDK for Windows, so I assume my callback class can skip the rest?**

It can't. According to the Zoom plugin's Windows session join example, the `IZoomVideoSDKDelegate` interface, which your callback class inherits from, has more than 80 pure virtual methods, and every one must be implemented. An empty body is acceptable for events you don't use. The example's `MyDelegate` class writes real logic for a few callbacks, such as `onSessionJoin` and `onChatNewMessageNotify`, and gives many others empty overrides like these:

```cpp
void onHostAskUnmute() override {}
void onCameraListChanged() override {}
void onProxyDetectComplete() override {}
```